Layoff headlines and the "documented and dire danger" of replacing humans with AI in crisis intervention are two worries that overlap in the crisis support world, and both deserve to be treated as real. That is the view of RAINN's CTO, whose answer is to keep the framing on automation, not replacement: "The tech does more so the mission can have more human connection, not less." The CTO is William Bondurant, and RAINN is the Rape, Abuse & Incest National Network.